Management at a furniture-removal firm has approved a project to draft moving quotes with Claude, and the tech lead has to turn "add Claude" into tickets for Monday's planning meeting. The whiteboard is blank because nobody on the team knows what the first decisions are.

Starting to build with Claude involves three things: choosing a model, picking how to build, and installing an SDK (a software development kit). The Claude Platform page "Start building with Claude", at https://platform.claude.com/docs/en/home, covers those steps, so each can become a ticket. For the model ticket, the latest options are Claude Fable 5.2, Claude Opus 5.6, Claude Sonnet 5.6 and Claude Haiku 5.5. A fourth ticket can follow the Quickstart at https://platform.claude.com/docs/en/get-started, which shows how to make a first API call in minutes.